A "python: command not found" error while running the claude-cookbooks summarization evaluation appears when no python binary is present. Promptfoo's default is to run `python` in the shell, so that name should point to the appropriate executable. A user can direct Promptfoo to a different binary by giving either a path such as `/path/to/python3.11` or just an executable found in PATH such as `python3.11`. The value goes in the `PROMPTFOO_PYTHON` environment variable.